# Decision guide: acting on verification results

Anthropic's `k12-check-for-understanding` skill (repository `anthropics/k12-teacher-skills`) tests each math item with two gates before delivery. Gate A counts the choices that can be defended from the stem (the question text) and its figure. Gate B applies each error named in the teacher's interpretation guide and sees which choice it produces.

**How many choices survived Gate A?**
- One: the item passes.
- Two or more: it is unanswerable as written, usually because the key (the intended answer) rests on a property the stem left unnamed. Naming the property while keeping the wrong choice comes first; removing the choice comes second.
- None, with an undescribed figure: the stem, choices and `<title>`/`<desc>` must be enough for a student who cannot see the picture. The missing text is supplied and the gate runs again.
- None, because the key is wrong: the item is reworked.

**Which choice did a guide row's error produce in Gate B?**
- Its own choice: the row passes.
- Another choice: the row fails. Claude corrects whichever is mistaken, the choice or the row's claim, then checks the row where the error landed.
- The error cannot be applied to this stem: the wrong choice is unreachable and is swapped for one the stem can produce.

**Is the item constructed-response?** It has no wrong choices to test, so Gate B checks that each response type named in the guide is one a student could produce on this item.

**Was anything changed?** The gates run again on it, since repairing a stem can break a choice that had been sound. The handout and guide are rewritten in place in `$OUTPUT_DIR`, so the teacher meets the fixed version first.

**Does it still fail?** The item is replaced, not patched again.